**The import dialog in Claude Desktop asks me to "Choose where to import from" and shows two rows. Which one brings over my chats from the Claude for Government website?**

Use the **From the web** row. That is the import from Claude for Government Web (the web app), and it has the **Sign in to Claude for Government Web…** button. The other row, **From another computer**, has a **Choose file** button and is meant for a zip file, used when moving Claude Desktop data between computers.

The dialog opens on this choice under two conditions: your Claude for Government organization also allows export and import between computers, and you are running Claude Desktop 6.6395.0 or later.